**Questions and answers: submitting charts to /validate-data**

*What is `/validate-data`?*
It is a command in Anthropic's Data Analyst plugin that reviews an analysis before it is shared with stakeholders.

*Can charts be submitted for review?*
Yes. Charts and their underlying data are one of five accepted forms of input. The other four are a document or report in the conversation, a file (markdown, notebook or spreadsheet), SQL queries and their results, and a description of methodology and findings.

*Does the chart review always run?*
The skill makes its visualization step conditional. It applies if the analysis includes charts.

*What does the step check about axes and scales?*
It asks whether axes start at appropriate values, and for bar charts that value is zero. Where charts are meant to be compared, it asks whether their scales are consistent.

*What about titles and visual effects?*
The skill has Claude check that each title accurately describes what the chart shows. It looks for truncated axes, inconsistent intervals and 3D effects that distort perception, and it asks whether the visualization could mislead a quick reader.

*Does the skill propose fixes or only flag problems?*
A separate step tells Claude to provide specific, actionable suggestions. Better visualizations or framings for key points are one of four kinds it names. The remaining three are additional analyses that would strengthen the conclusions, caveats or limitations that should be noted, and missing context that stakeholders would want.

*Where do chart findings appear?*
The "Validation Report" template has a Visualization Review heading for any issues with charts or visual presentation, followed by Suggested Improvements.